The report skeleton of `/claude-api cost-optimize`, the Claude API cost-optimization workflow, fixes this section order:

1. Scope, quality bar, baseline, platform, and pages fetched with dates
2. Token profile
3. Ranked shortlist
4. Proposed changes
5. Levers skipped and why
6. Next step or approvals needed

The final section holds a request for a measurement budget, an eval prerequisite, or "no changes recommended". Apart from this order and the shortlist's required columns, the format is flexible.